The `zoom-meeting-sdk-windows` skill, in the partner-built Zoom plugin for Claude, gives newcomers to the Zoom Meeting SDK for Windows a three-part learning order. They begin with the SDK architecture pattern, which the skill says works for all 35+ features. They move on to the authentication pattern, which gets a working bot joining meetings. They finish with the Windows message loop, which the skill ties to "the #1 reason callbacks don't fire".